**I've always assumed the default 5-minute prompt cache is fine for everything. Is there any reason to change it for Message Batches API jobs?**

Batch timing is the reason. Claude's prompt cache keeps a processed prompt prefix for a minimum lifetime, or TTL, which is 5 minutes by default, with 1 hour offered as a longer option. It's common for Message Batches API requests to take between 5 minutes and 1 hour to complete, so a batch job can easily run longer than the default lifetime.

For that reason, the 1-hour cache is typically the better choice for batches, and it can help improve your cache hits. It doesn't guarantee them: batch requests can be processed concurrently and in any order, so hits are still best-effort.